Some newly created private projects at a furniture design studio return `404` the first time a script tries to read their labels. The developer wonders which setting in claude.ai could cause that from day one.

The setting is **Require trusted devices**, under **Remote sessions** on the Capabilities page under **Organization settings** in claude.ai. While it is on, a private project that someone creates on a trusted device can start out protected. Protection applies to projects in the new projects experience and limits their use to devices that people registered as trusted. Because an Admin API key isn't tied to a device, Claude Platform's project tag endpoints (beta) answer requests for a protected project's tags with `404`.

Switching the setting off isn't a fix for those projects: a project stays protected if the organization later turns **Require trusted devices** off.